Six fixed tools are not enough for an agent that also needs, say, an inventory lookup of your own. On a self-hosted Claude Managed Agents environment, that need rules out the `ant` CLI worker (`ant beta:worker poll`), which offers `bash`, `read`, `write`, `edit`, `glob` and `grep` and nothing more. Run the worker from the SDK instead. There, the lower-level `tool_runner()` accepts the tools produced by `beta_agent_toolset(env)` (TypeScript: `betaAgentToolset(env)`), used together with an `AgentToolContext(workdir=, client=, session_id=)`, and this is how tools get added or replaced.